Ownership of active work in the Model Context Protocol (MCP) Inspector V2 Working Group was split as follows in its charter of 2026-04-11. Bob Dickinson held the shared-code architecture, Inspector Core, together with the command-line and terminal front-ends, the CLI and TUI Inspectors. Cliff Hall and Ola Hungerford held the browser work, "dumb" Mantine/TypeScript components with real MCP/Core interfaces, called the Web Inspector UI. All of these carried the status In Progress.